**Why a tool approval on an SSH host does or doesn't carry over**

Whether a user is prompted again for a managed MCP server's tool in the next Code session on an SSH host depends on the SSH client. Connections through the device's OpenSSH client let Claude Desktop on 3P (20.10192.0 or later) remember the grant for that host, while the app's built-in SSH client limits it to the current session. A fresh prompt also appears after the administrator edits how the server's entry connects, its address for example. This behavior describes **Always allow** for tools of `managedMcpServers` servers, excluding a built-in connector's write tool.